Sound engineer Yusuf will feed Zoom meeting audio into his studio's processing tool and asks the developers exactly what format will arrive, and whether the captions can change language mid-call.

They started from the manual RTMS WebSocket example in the Zoom plugin for Claude (`anthropics/knowledge-work-plugins`), whose handshake on the media (data) WebSocket sets these values:

```javascript
payload_encryption: false,
media_params: {
  audio: {
    content_type: 2,            // RAW_AUDIO
    sample_rate: 1,             // 16kHz
    channel: 1,                 // Mono
    codec: 1,                   // L16 (PCM)
    data_opt: 1,                // Mixed stream
    send_rate: 20               // 20ms chunks
  },
  transcript: {
    content_type: 5,            // TEXT
    src_language: 9,            // English
    enable_lid: false           // Fixed language, no auto-switch
  }
}
```

With these settings the example requests raw 16kHz mono L16 PCM as one mixed stream in 20ms chunks, with payload encryption off. The transcript is English text, and because `enable_lid` is false the language stays fixed with no automatic switch.